**Users, auto receptionists and call queues in Zoom Phone call handling**

Three kinds of Zoom Phone extension can be the target of a call handling request. One is a user, another is an auto receptionist, and the third is a call queue. This list of three comes from `call-handling-patterns.md`, a reference in the phone skill of the partner-built Zoom Plugin for Claude, which names them as the supported extension targets of the Zoom Phone call handling API.